Leads slipping through is the complaint of Dev, a fictional design studio owner being set up on Anthropic's Small Business plugin. Claude asks for two functions, a CRM (customer relationship management tool) and the inbox, without naming platforms. Dev's CRM, Pipedrive, is unsupported, and Dev chooses CSV exports for now. Claude agrees, leaves "connect Pipedrive" as a phrase for later, and turns to connecting email, which lets it find customer threads awaiting a reply and draft responses. This exchange forms Branch B of the smb-onboard skill's example.